**So here's a surprise: I only enabled prompt logging in Claude Code, and now Claude's answers are showing up in our OpenTelemetry backend too. I thought those were two independent switches?**

They are linked until you set the second one explicitly. When `OTEL_LOG_ASSISTANT_RESPONSES` is unset, `OTEL_LOG_USER_PROMPTS` decides whether the `response` attribute of `claude_code.assistant_response` events contains text. Enabling prompt logging therefore exports responses as well.

To log prompts while responses stay `<REDACTED>`, set both variables:

```bash
export OTEL_LOG_USER_PROMPTS=1
export OTEL_LOG_ASSISTANT_RESPONSES=0
```

With response text off, you also stop receiving the `assistant_response` events that carry a `tool_use_id`, which record messages Claude sends by calling a tool.